**`BetaToolRunner` in the Anthropic Java SDK has no `until_done()`**

`BetaToolRunner` is the Java SDK's beta tool runner, an iterable of Claude's messages that runs requested tools automatically. Unlike the Python SDK's runner, it offers no `until_done()` shortcut. The final message is obtained by iterating until the runner is exhausted and holding on to the last item. Below, `runner` was created with `client.beta().messages().toolRunner(...)`.

```java
BetaMessage finalMessage = null;
for (BetaMessage message : runner) {
    finalMessage = message;
}
```